Two configuration profiles ship with a satellite-mission planning assistant on Claude Opus 5.6 (`claude-opus-5-6`): an everyday one, and a deep-analysis one at the `max` effort level. Both have long sessions summarized automatically, and the developer must pick an output limit for each.

The feature in use is threshold compaction, a beta on the Messages API (`compact_20260112`, header `compact-2026-01-12`), and `max_tokens` also caps the summary it writes. Claude Opus 5.6 writes long summaries, so the everyday profile needs `max_tokens` of at least 16,000. At the `xhigh` or `max` effort level the minimum rises to 64,000, and the response should be streamed, which covers the deep-analysis profile. Going lower carries a quiet risk: the summary can be cut off or missing while the API reports no error.